Every Monday a content coordinator opens a folder of new product shots and types in labels by hand. He never finishes before the next batch arrives, and a colleague labels the same kind of photo with different words.

His problem matches the one described in Anthropic's case study on Wedia Group, a provider of digital asset management (DAM) systems for organizing and searching visual content. Wedia's clients include major enterprises and brands, and they generate thousands of images and videos monthly. All of that material must be tagged, organized and made searchable in the DAM system. Before Wedia integrated Claude, tagging this volume manually was time-consuming, and it led to inconsistent or incomplete metadata, the descriptive information attached to each file. Wedia responded by having Claude analyze and describe uploaded images automatically.